**Where do I start when swapping out an Anthropic Admin API key?**

*Question:* New to this. I've been asked to replace the Admin API key that our organization management tool uses. What do I do first?

*Answer:* Begin by creating a new key, with the ordinary key-creation steps for your type of organization. A Claude Console organization (`platform.claude.com`) gets a new Console Admin API key. A Claude Enterprise organization (`claude.ai`) gets a new Enterprise Admin API key, which you make from the **Keys** section of the API settings page by clicking **Create key**. For the Enterprise key, list every scope (permission) your tool needs beforehand, because scopes can't be added later. After the new key exists, point the tool at it, verify its calls, and then delete the old one.